Luis manages checkout for a concert ticket seller. Fans complain that the assistant feels sluggish because they stare at a motionless screen after asking for seats. What they feel has a name in Anthropic's "A guide to the anatomy of effective commerce agents," published September 2, 2026: perceived latency, defined as the time a user feels until the screen does something. It differs from end-to-end latency, which runs until the task is complete.

The guide calls perceived latency especially critical in consumer-facing use cases like his, where any transaction friction affects checkout rates and revenue. It lists two techniques that shorten the wait without touching the model. One streams UI components to the client as they form, and the other shows a short plain-language progress line for each step while the agent gathers context.